# Worked example: which TTL control wins in Claude Code

Several controls can set the prompt cache TTL (time to live: five minutes or one hour of idle time before a cached prefix expires) in Claude Code. Requests belong to one of two buckets, the main conversation or everything else, and Claude Code uses the first match in this list:

1. `FORCE_PROMPT_CACHING_5M=1`
2. The bucket's environment variable
3. The bucket's setting
4. For a subagent's requests, `cacheTtl` in the subagent's `experimental` frontmatter field
5. `ENABLE_PROMPT_CACHING_1H=1`
6. The default for the bucket

**Starting point.** A developer on an API key has `ENABLE_PROMPT_CACHING_1H=1` set and nothing else. Nothing above step 5 matches, so both buckets request one hour.

**A subagent opts out.** One subagent's `experimental` field now has `cacheTtl` set to `5m`, which needs Claude Code v2.1.248 or later. Step 4 comes before step 5, so that subagent's requests use five minutes while the main conversation keeps the hour.

**A bucket setting appears.** The developer sets `subagentPromptCacheTtl` to `1h` (v2.1.242 or later). As the step 3 match, it outranks the frontmatter, and the subagent requests one hour again.

**The override.** Adding `FORCE_PROMPT_CACHING_5M=1` puts both buckets on five minutes whatever the other controls say. It is meant for debugging cache behavior, comparing the two TTLs, or overriding a longer TTL from managed settings.

One exception applies at step 4: while a Claude subscription is using usage credits, Claude Code ignores a `1h` value in a subagent's `cacheTtl`.